The Claude API adds a short note to the system prompt for Claude Opus 5.6 and Claude Sonnet 5.6. This note tells the two models about how fast they write. According to Anthropic, the result is that their estimates of how long their own work will take are closer to the actual time. Anthropic described the mechanism in its claude.com changelog on December 21, 2026.